Meta Ad Library exposes a brand's numeric Facebook page ID in its URL. To get it, open https://www.facebook.com/ads/library/, search for the brand, click it to open its ad library page, and copy the value of `view_all_page_id=`. For `?...&view_all_page_id=155577444523958`, the ID is `155577444523958`. The QuickDesign skill estimates about 15 seconds of the user's time and calls this the most reliable fallback for:

```bash
quickdesign spy add <numeric-id>
```